**Onboarding memo: your first outcome on Claude Managed Agents (Python SDK)**

Welcome. Your first ticket says only "summarize open bugs by component in a CSV." That is one deliverable, so it runs as an outcome on Claude Managed Agents (beta): the agent works, a separate grader scores the result against a rubric, and the agent revises if needed.

Nobody attached a rubric, and you do not need to wait for one. The ticket text supports a draft of 5-10 concrete criteria spanning format, required content and minimum quality. Mark it as a starter to tune.

```python
# Starter rubric - tune
RUBRIC_MD = """
- Output is one CSV with a header row
- Columns include `component` and `open_count`
- `open_count` is numeric
- Each component appears once
- Closed bugs are excluded
"""

client.beta.sessions.events.send(
    session_id=session.id,
    events=[{
        "type": "user.define_outcome",
        "description": "Summarize open bugs by component in a CSV",
        "rubric": {"type": "text", "content": RUBRIC_MD},
    }],
)
```

Here `session` is a session you already created with `client.beta.sessions.create`.

Before sending, read `description` and `rubric` together. If the description asked for a CSV and the rubric insisted on a slide deck, the two would contradict each other. The `failed` result exists for that situation, where the rubric fundamentally does not match the task, and the session goes `idle` after it.

Once grading begins you will see three event types in sequence. `span.outcome_evaluation_start` appears when the grader picks up an iteration. `span.outcome_evaluation_ongoing` is the heartbeat during scoring. `span.outcome_evaluation_end` arrives when that iteration has been graded, and its `result` field determines what happens next.